**Evidence for the discernment-nudge skill**

Anthropic's discernment-nudge skill, which detects complex tasks and prompts Claude to suggest further validation, was tested with a few enterprises. The Anthropic Education Report "How people check Claude's work," dated 2026-09-10, described the outcome: the evidence suggested that inserting pauses into a workflow increases discernment, the judging of AI output for accuracy and relevance. The report called this evidence directional. It also listed intervention studies measuring the skill's impact on organizations as planned future work.